**Q: Long-time `jq` user here. Can `ant` pick fields out of a response by itself, or do I keep piping?**

It can do that itself. The Claude API's `ant` CLI has `--transform`, which filters or reshapes the response before printing. The expression language is GJSON path syntax, so write GJSON paths there. For unquoted strings, `-r` (long form `--raw-output`) removes the surrounding quotes the way `jq -r` does:

```bash
AGENT_ID=$(ant beta:agents create \
  --name "My Agent" \
  --model '{id: claude-opus-5-6}' \
  --transform id --raw-output)
```

Error responses have their own pair of flags. `--transform-error` works like `--transform` and `--format-error` works like `--format`, but both apply to errors. Note that `--raw-output` and `--format raw` are separate options: the second prints the response body's raw JSON bytes.